`sandboxwarmpools` and `sandboxclaims` in the `cma` namespace must all be deleted when you enable the `cma-egress` gateway in a self-hosted Claude Managed Agents environment on Kubernetes that has run sessions. Older sandboxes can't start their workers after the change. Copy needed files first: every session's `/workspace` files, finished sessions included, are permanently deleted.

```bash
kubectl -n cma scale deployment cma-dispatcher --replicas=0
kubectl -n cma delete sandboxwarmpools --all
kubectl -n cma delete sandboxclaims --all
```

On Google Kubernetes Engine, add `kubectl -n cma delete sandboxes --all`. Repeat `kubectl -n cma get sandboxes,pods,pvc` until it finds nothing.